viaNexus, the company behind the viaNexus vAST listing in the Claude marketplace, calls itself "the leading financial data marketplace and fintech infrastructure for AI workflows." That ranking is the company's own description. viaNexus says it offers one unified integration that serves four areas: agentic finance, global macro, corporate actions and equity research.